The `output_tokens` value on a Claude Agent SDK assistant message is a placeholder, not the real output count. Claude Code builds each assistant message from the usage the API reported when the response began, before the response was generated. The other per-step values are dependable: after messages with duplicate IDs are skipped, input and cache token counts are accurate. Output tokens should be read from the result message, in both the TypeScript SDK (where per-step usage is `message.message.usage`) and the Python SDK (where it is `AssistantMessage.usage`).